A meeting-notes app lets users connect a chat workspace and an issue tracker, and its agent on Claude Managed Agents posts action items to both. A user clicks "Disconnect" on the tracker alone. The developer needs that one token gone while the chat connection keeps working.

Both tokens are credentials inside the user's vault, the per-user collection that sessions reference by ID. Archiving the whole vault would cascade to every credential, taking chat down too. The narrower call targets a single credential:

```
POST /v1/vaults/{id}/credentials/{cred_id}/archive
```

Here `{id}` is the user's vault and `{cred_id}` is the tracker credential. The request purges that credential's secret payload. If the app subscribes to webhooks, a `vault_credential.archived` event tells it the archival happened. Vaults are in beta, so requests carry the `managed-agents-2026-04-01` header.